Marcus, an Owner of his company's Claude organization, has been asked by the support team for quicker answers from Claude in Slack. He searched the Claude Tag admin pages and found nothing about speed.

He needs to allow fast mode, which gives a thread faster output at a higher cost per token, and the control lives with the Claude Code settings because Claude in Slack and Claude Code share it. There are two steps:

1. Go to **Organization settings > Claude Code** (claude.ai/admin-settings/claude-code) and turn on the **Fast mode** toggle under **Capabilities**.
2. Go to **Organization settings > Usage** (claude.ai/admin-settings/usage) and turn on usage credits, because fast mode draws from them.

The setting is off by default on the Team and Enterprise plans. If Marcus's organization is billed through AWS Marketplace, he'll find the **Fast mode** toggle locked.